AI Writer, Autofill and Enterprise Search are Claude-powered features that Notion's users rely on daily. AI Writer helps users create and refine content. Autofill populates database fields automatically. Enterprise Search lets users ask about anything in their workspace and get answers drawn from their entire knowledge base and connected apps. Notion co-founder Simon Last said, "We've integrated our retrieval system throughout the platform, including in our writing assistance."